**`access_via` on `claude_security_knowledge_document_deleted`**

On the Claude Compliance API activity `claude_security_knowledge_document_deleted` (`GET /v1/compliance/activities`), `access_via` states how the actor was authorized to delete a knowledge document from a Claude Security scan project:

- "owner": the scan project's owner.
- "member": an individually added member.
- "organization_share": the project is shared with the actor's organization.
- "organization_admin": an administrator of the organization's security scanning.
- "organization_capability": one of the organization's all-projects capabilities, such as "Manage all projects", which apply to every project in the workspace.

The field is absent when no project relationship was involved.